Three questions reach the developer of a language-tutoring app from one school: can its limit be $49.50, how high can it go, and will anyone be warned before lessons stop?

The school pays through Linked billing, a beta Claude Platform feature that bills the app's Claude usage to the school's organization, and the limit is the app's monthly spend cap. The Console takes whole dollars, so $49 or $50 works and $49.50 doesn't. There is no practical maximum once the app is live; other rules apply while it's being tested. The smallest cap is $0 USD, which refuses every request.

Anthropic emails the school's Admin and Billing members at 80 percent of the cap and again at the cap: $40 and $50 for a $50 cap. A $0 USD cap gets neither email, and delivery of these emails isn't guaranteed.